Does a subagent halt after the server refuses one of its tool calls? In Claude Managed Agents (beta) multiagent sessions it does not. Take a subagent working through a batch of records: if one call is refused, an error tool result lands on its own thread stream, and the subagent goes on running. This is how a server denial under the `auto` tool permission behaves. A client that wants the subagent stopped can send `user.interrupt` with that thread's `session_thread_id`.